**`ANTHROPIC_DEFAULT_MODEL` and the Default option**

Besides choosing the starting model for new sessions, `ANTHROPIC_DEFAULT_MODEL` (Claude Code v2.1.236 or later) affects the Default option. Claude Code resolves Default to the variable's model unless an organization default model applies. When Default does resolve to the variable's model, the Default row in the `/model` picker shows the label "Set by ANTHROPIC_DEFAULT_MODEL".